**Q: I thought the Claude API's spend limit increase list only shows open requests by default. Why am I getting approved and denied ones too?**

There is no default status filter. When you omit `status[]` on the beta endpoint `GET /v1/organizations/spend_limit_increase_requests`, it returns requests of all statuses. To narrow the list, pass the optional query parameter `status[]`, an array of `BetaSpendLimitIncreaseRequestStatus` values. The three allowed values are `"approved"`, `"denied"` and `"pending"`. The value for requests that are still open is `"pending"`:

```bash
curl -G https://api.anthropic.com/v1/organizations/spend_limit_increase_requests \
    --data-urlencode 'status[]=pending' \
    -H 'anthropic-version: 2026-10-21' \
    -H "Authorization: Bearer $ANTHROPIC_API_KEY"
```